**Q: I'd like to show a "consulting advisor" spinner in my chat UI. Which streaming events tell me when to start it?**

Watch for a `server_tool_use` block with `name: "advisor"`. In the Claude API's advisor tool (beta), that block announces that the executor (your request's model) is about to consult the advisor model. The executor's stream pauses once the block closes with `content_block_stop`, which is the natural moment to show the spinner.

Nothing from the advisor appears while it works, because its sub-inference, a separate model run, does not stream. The only traffic during the pause is the standard SSE `ping` keepalive, sent roughly every 30 seconds. Don't make the spinner depend on pings, since a short advisor call might finish without any.